Between 30 and 60 references, grouped by category and spanning 60 to 150 lines, is the target size for the reference list of a drafted clinical study protocol. Claude is told to draw them from the research data collected in Step 1. This specification describes Section 11 (References), which is written during Step 4, "Clinical Protocol Operations and Statistics," of the clinical trial protocol skill in Anthropic's life-sciences repository on GitHub.